Already using Terraform with a Claude Console organization and now adding Claude Tag? The existing provider block won't cover it. The Claude Tag API is a beta restricted to Claude Enterprise organizations, and a Claude Enterprise organization is separate from a Claude Console one. Write two provider blocks, one per organization, using what the Anthropic Terraform provider calls multiple identities.